"Let's optimize the bill after launch," says a developer finishing a courier-support agent for a food delivery company. The agent runs on the Claude API, will handle heavy traffic, and sends the same tool definitions each time. She has heard that storing those definitions for reuse costs extra up front.

It does, but the extra cost is recovered almost at once. With prompt caching, a cache write carries a 25 percent markup over base input pricing, and that markup pays back on the second request that hits the cache. A high-volume agent with stable tool definitions passes that point quickly and keeps reusing the cached prefix across thousands of requests.

So the reasonable first step for her agent is to enable prompt caching on the tool definitions from the start. Caching reduces what those tokens cost on later requests; it does not shrink the context window usage.